Admins who want the network events of a single scope, and not those of the entire organization, can narrow the download with the Scope filter on the Network events tab of the Activity page. An admin switching the product off organization-wide is now asked to confirm, with a dialog describing what stops. Both changes were announced in the Claude Code 2.1.323 changelog for Claude Tag.